Handsontable Skills is a plugin in the Claude marketplace. It provides Claude skills for two pieces of software. The first is Handsontable DataGrid, a JavaScript data grid component, and the second is HyperFormula, a headless spreadsheet calculation engine. The plugin's marketplace page summarizes it as "Claude skills for Handsontable DataGrid (JavaScript data grid component) and HyperFormula (headless spreadsheet calculation engine)".